**Why some of Claude's text doesn't print**

If an async tool loop on the Claude Messages API seems to show less than Claude returned, look at which blocks it prints. The reference Python loop outputs `text` blocks and nothing else, which hides any text delivered in a `thinking` block. Storage follows a different rule from display. Since responses can include thinking blocks, the loop saves the complete `content` of every response to `messages`, and your own loop should do the same.